An administrator moved the token-script settings onto a bootstrap server, which delivers configuration to Claude Desktop on 3P (the app's third-party mode), and found they did not apply until each person approved them.

Six credential-helper keys are consent required:

- `inferenceCredentialHelper`
- `inferenceCredentialHelperWindows`
- `inferenceCredentialHelperArgs`
- `inferenceCredentialHelperTtlSec`
- `inferenceCredentialHelperTimeoutSec`
- `inferenceCredentialHelperSilentRefreshEnabled`

A value for any of them that a bootstrap server delivers applies only after the user approves it, unless machine-scoped device management set that server's address. The `trustBootstrapDelivery` key overrides that default. A value set in an MDM profile, the local configuration file or the Enterprise Admin Console needs no approval. To avoid the approval step, the administrator can set the bootstrap server's address through machine-scoped device management, override the default with `trustBootstrapDelivery`, or move these six keys into one of the places that need no approval.